Writing new test cases for a greeting-card verse generator on the Claude API takes the developer a long time, and his eval's results are too noisy to separate two prompts. He is looking for the least costly fix.

Reps come first. A rep is a repeated run of an existing case, and adding reps is the cheapest way to lower the noise floor, the margin of uncertainty on a score difference. Paired designs make those reps go further. Adding cases is the next lever in order of cost. For a pass-rate the floor is roughly `1/sqrt(n·R)`, with n cases and R reps, so the two act as knobs on the same dial. That is why cases and reps are budgeted together at the moment the set is sized, not by fixing the case count and considering reps afterward.